**After an acquisition we have a second SPIRE deployment with a different trust domain. Can I point new federation rules at our existing Anthropic issuer?**

No. In Workload Identity Federation for the Claude API, a federation issuer is the registered identity provider whose keys Anthropic uses to validate tokens. Each SPIRE trust domain signs its JWT-SVIDs (signed JWTs carrying a workload's SPIFFE ID) with its own keys and runs its own OIDC Discovery Provider. The acquired domain therefore needs a separate issuer registration.

Once it exists, set `issuer_id` on each new rule to that issuer's `fdis_...` ID. A rule must be bound to the issuer that owns the SPIFFE IDs it matches, so rules for the original domain stay on the original issuer.